**Q: Does the federation issuer response tell me anything about polling, like failures or the next fetch?**

Yes. The example response of the Claude API's Get Federation Issuer endpoint includes a `poll_status` object with three fields, named `consecutive_failures`, `last_fetched_at` and `next_poll_at`:

```json
"poll_status": {
  "consecutive_failures": 0,
  "last_fetched_at": "2019-12-27T18:11:19.117Z",
  "next_poll_at": "2019-12-27T18:11:19.117Z"
}
```

It is part of the `FederationIssuer` object, the record of an external OIDC identity provider registered for your organization. Fetch it with `GET /v1/organizations/federation_issuers/{federation_issuer_id}` using an OAuth access token that has the `org:admin` scope; Admin API keys don't work on this endpoint.